At a small rural school, one instructional coach supports everyone from the kindergarten teacher to the twelfth-grade English teacher. She is concerned that a planning assistant would give all of them the same lesson shape.

The `k12-lesson-plan-creation` skill in Claude for Teachers treats grade band as the primary structural branch of an English language arts (ELA) lesson. Its ELA reference tells Claude to determine the band from the grade level and apply the matching structure before drafting. There are four bands:

- **K–2**: foundational literacy, either phonics/decoding or read-aloud/comprehension
- **3–5**: transitional comprehension
- **6–8**: literary and rhetorical analysis
- **9–12**: sophisticated analysis and argument

The kindergarten request therefore leads to a foundational literacy structure, while the twelfth-grade request leads to analysis and argument. If a teacher leaves out the grade level, it is the first thing Claude is told to ask for.